A site reliability engineer browsing Anthropic's oncall-kit repository on GitHub opened a file that read like a real outage and wondered whether a production incident had been published by mistake. It had an alert name, a timestamp and a named engineer.

Nothing real had leaked. The file, `test-fixtures/corpus/threads/INC-2036.md`, is a test fixture, meaning invented sample data, and its heading says so: "INC-2036 — 2026-05-24 (FICTIONAL — test fixture)".

The made-up thread follows one incident from start to finish. `alerts-bot` reports `deploy-error-rate` firing at 11:17. An on-call engineer named Priya Shah lists her investigation steps: error rate by release tag, a diff against the previous release, and the pipeline's canary results. She records the root cause as "config-only deploy flipped feature flag default", notes the fix as a reverted config, and at +21m writes that metrics are back to baseline.